Managing an organization's Claude Code ecosystem has, in several organizations, become the dedicated work of a function that blends the PM role with the engineer role. In its May 14, 2026 guidance on using Claude Code in large codebases, Anthropic reported this hybrid position as one that was still emerging and gave its name as "agent manager."